A real estate agent with no technical background hears that Claude can text and call through a phone add-on, but she expects to be asked for a long secret string to copy from a developer dashboard, and she doesn't know what signing up costs.

For AgentPhone, no API key is required in Claude. The connector connects via OAuth, a sign-in method in which she authorizes access with her AgentPhone account, and its listing says this takes seconds. Sign-up is free at agentphone.ai. Her steps are to create an account at agentphone.ai, choose Add to Claude on the AgentPhone listing in the Claude marketplace, and connect through OAuth using that account.